**The paging log in Anthropic's On-Call Kit**

The On-Call Kit (GitHub repository anthropics/oncall-kit) is a reference implementation for putting Claude in a team's incident channel, where it investigates alerts and posts a first-pass diagnosis while a human decides what to do. It is not maintained and does not accept contributions. Among its templates is `templates/paging-log.md`, which sets the layout of a monthly paging log.

Rule 3a of the kit's CLAUDE.md requires Claude to append an entry to this log on every page or no-page decision. A choice not to page someone is therefore recorded just as a page is. The heading of each entry states which of the two outcomes was chosen:

```
## {{ts}} · {{signal}} · DECISION: {{page @handle / no-page → morning log}}
```

That line carries three things: the timestamp, the signal, and the DECISION, which reads either "page @handle" or "no-page → morning log". Five fields sit beneath it, in this order: Values, Clause, Ambiguity, Ladder and Links.

The log has two consumers. It is the tuning data for alert-gardening, the kit's term for post-incident rule proposals. It is also where the handoff gets its on-call-health and intake-health numbers.

Each file covers one month, and its title line is `# paging-log.md — {{YYYY-MM}}`. New entries are added newest first, so the most recent decision appears at the top of the list of entries. Rotation is monthly: the current file moves to `paging-log/{{YYYY-MM}}.md` and a fresh `paging-log.md` is started.